`client.beta.messages.create(...)` is the Python SDK entry point for the Claude API's server-side refusal fallbacks, the beta feature that re-runs a declined request on another model. The call carries a beta flag in `betas` and a list of model objects in `fallbacks`:

```python
import anthropic

client = anthropic.Anthropic()

response = client.beta.messages.create(
    model="claude-fable-5-2",
    max_tokens=16000,
    betas=["server-side-fallback-2026-07-01"],
    fallbacks=[{"model": "claude-opus-4-8"}],
    messages=[{"role": "user", "content": "Review this deployment script."}],
)
```

The list form also accepts `server-side-fallback-2026-06-01`, while any other `server-side-fallback-*` value returns a 400. The Batches API rejects `fallbacks`; Amazon Bedrock, Vertex AI and Microsoft Foundry do not offer it, and Claude Platform on AWS is not listed.